# Artifacts in Claude Code

A terminal handles text well, but some results are easier to understand by looking at them and clicking through them. Claude Code covers those cases with artifacts. An artifact is a live, interactive web page that Claude Code publishes from your session to a private URL on claude.ai. You view it in a browser, and the page updates in place while the session keeps going, so the same link shows the work as it develops.

The test for using one is the medium. When Claude's output would be tedious to read line by line but quick to grasp visually, an artifact fits. The raw material can be anything the session is able to reach, which includes your codebase and any data that Claude pulls through your connected tools. A page built from that material can show what would otherwise take paragraphs to describe.

Visibility begins with you alone. An artifact remains private to its creator until it is shared, and sharing happens from the page header. Three levels of visibility exist: you can keep the page private, share it with your organization, or publish it to a public link.

Two limits are worth knowing before you plan around the feature. First, artifacts are offered on the Pro, Max, Ultra, Team, and Enterprise plans, and the plan is only part of the picture, because further availability requirements apply as well. Second, an artifact is not the place for an internal tool that needs a backend. A tool of that kind belongs on your own infrastructure, deployed there instead of being published as an artifact.